A founder who keeps his startup's books himself wants to set up monthly summaries of staking rewards once and avoid redoing the setup each quarter. He asks what dates he should enter.

Usually none. The `tres-rollup-rules` skill in the TRES Finance plugin for Claude Code prefers open-ended rollup rules, meaning rules that consolidate matching sub-transactions with no start or end date. Such a rule defaults to "from the beginning of time, indefinitely", so it keeps catching matching transactions going forward.

The skill sets `startDate` and `endDate` only when the user explicitly wants the rule bounded. If he later wanted a rule limited to one period, he would need to say so. Naming a period just for the analysis does not bound the rule.